**What `--push-outcome-on-release` doesn't save**

`--push-outcome-on-release` has a Claude Code self-hosted runner make a best-effort push of outcome branches before release, but some work falls outside it. Uncommitted changes are still lost when the session resumes. Repositories checked out through a `checkout` lifecycle hook aren't pushed, so snapshot those from the `post-session` hook. These gaps are known limitations of self-hosted environments, which are in public beta on Team and Enterprise plans.